**Q: I wrote a long reply explaining why Claude's finding is wrong, and the thread is still sitting there open. I thought replying would close it?**

Replying doesn't close it. In Code Review, the managed service in which Claude reviews GitHub pull requests, a reply is the way to explain or disagree, and the thread stays open afterward.

Your reply does get read. The next review of the pull request goes through the replies on its earlier findings, and it can then resolve the thread or post one follow-up reply. To get that next review going, post `@claude review` as a top-level pull request comment. If your aim is simply to dismiss the finding, resolve the thread yourself on GitHub, though a **Claude Approvals** check may not count your resolve.